**What exactly counts as an "organization" in Claude Enterprise? Is it just our company?**

Not necessarily. In Claude Enterprise, an organization is the boundary around your members, groups, settings, and data. Your company is the business you work for, and the two don't have to match one to one: a company can run a single Claude organization or several.

Contracts set the minimum number. Each contract with Anthropic creates at least one organization, so a company with one contract has at least one, and a company whose business units hold two separate contracts has at least two. During rollout planning, it helps to reserve the word "organization" for the boundary in Claude and to say "company" when you mean the business.